When a load balancer or another proxy terminates TLS ahead of Claude Code's self-hosted Agent Proxy, the last hop to the proxy's listener is unencrypted. Runner credentials, session credentials, and the secret that a runner starts with all cross that hop in plain HTTP. For that reason the hop belongs either on loopback or on a private network reachable by the terminator alone. The setting that declares this arrangement to the proxy is the environment variable `SELF_HOSTED_AGENT_PROXY_TLS_TERMINATED_IN_FRONT=true`; its default is `false`.